# Code review: treating `unknown` as "no access"

The Python function under review processes entries returned by the List Connector RBAC Roles endpoint, part of the beta Connectors API for Claude Enterprise organizations. Each entry describes what one RBAC Role grants for one Connector.

```python
def roles_without_access(entries):
    return [e["rbac_role_id"] for e in entries if e["granted_via"] is None]
```

**Problem.** `granted_via` is null for two different `permission` values, `blocked` and `unknown`, and the function merges them. Only `blocked` means that the role does not grant the connector. `unknown` means that the endpoint did not determine the role's access, either because the role holds more permissions than the endpoint reads or because the role was no longer found when its permissions were read. Reading it as `blocked` is wrong.

**Suggested change.** Branch on `permission`:

```python
def split_roles(entries):
    blocked = [e["rbac_role_id"] for e in entries if e["permission"] == "blocked"]
    unresolved = [e["rbac_role_id"] for e in entries if e["permission"] == "unknown"]
    return blocked, unresolved
```

For each unresolved role, request the same page again. If `unknown` comes back a second time, look the role up with the List RBAC Role Permissions endpoint, using a key that has one of that endpoint's own scopes, such as `read:org_audit`.

**Remaining values.** The other three levels are `allow`, where members need not approve each tool call, `ask`, where members approve tool calls, and `custom`, where the role grants some of the connector's tools individually. For these, `granted_via` is `connector` if the role has a tool-access grant on this connector or one of its tools, and `all_connectors` if only the role's grant on all connectors covers it. The field locates a grant; it does not identify which grant set the level.